**`created_at[gt]`, `created_at[gte]`, `created_at[lt]`, `created_at[lte]`**

These four optional query parameters belong to `GET /v1/deployment_runs`, the beta Managed Agents endpoint of the Claude API that lists deployment runs. Each takes a date-time string and filters by creation time:

- `created_at[gt]` keeps runs created strictly after the time (exclusive).
- `created_at[gte]` keeps runs created at or after the time (inclusive).
- `created_at[lt]` keeps runs created strictly before the time (exclusive).
- `created_at[lte]` keeps runs created at or before the time (inclusive).

```
GET /v1/deployment_runs?created_at[gt]=2026-05-01T12:00:00Z
```